**Q: I'm new to this. I looked up our Bedrock agent with the Anthropic Terraform provider and the web fetch tool's `url_sources` came back null. Does that mean it can't fetch anything?**

It means the opposite: a null `url_sources` indicates the setting was never set, and that allows every source. In the `anthropic_beta_bedrock_agent` data source, which describes a Managed Agents agent on Amazon Bedrock, `url_sources` sits under `tools.agent_toolset_20260401.configs.web_fetch`. It is a read-only attribute stating which sources contribute URLs that the `web_fetch` tool may fetch. When it has a value, that value is always in the object form. Its nested attributes are `client_tool_results` (custom tools' results), `server_tool_results` (results of the `web_search` and `web_fetch` tools) and `user_input` (URLs in the text of user messages).